**Four company types in the dcf-model skill: a comparison**

A discounted cash flow (DCF) model values a company by projecting its cash flows and discounting them at the weighted average cost of capital (WACC). The dcf-model skill, part of the model-builder plugin in Anthropic's anthropics/financial-services GitHub repository, lists variations of that model for four kinds of company. Two of them come with numeric ranges.

| | High-growth technology | Mature or stable |
|---|---|---|
| Projection period | Longer, 7-10 years | Shorter, 3-5 years |
| Growth | Higher initial rates, 20-30% | Modest, GDP +1-3% |
| Margins | Significant expansion over time | Stable |
| WACC | Higher, 12-15% | Lower, 7-9% |
| Emphasis | Unit economics (users, ARPU) | Cash generation and capital allocation |

ARPU is average revenue per user, one of the per-unit measures the skill names for technology companies.

The other two variations are described as methods, without ranges. A cyclical company is modeled through the economic cycle. Its margins are normalized at mid-cycle, trough and peak scenarios are both considered, and beta, an input to the cost of equity, is adjusted for cyclicality.

A multi-segment company is broken apart. The skill recommends a separate DCF for each business unit, each with its own growth rates and margins, combined in a sum-of-parts valuation. Synergies between the units are also to be considered.

Put side by side, the variations change different things. The high-growth and mature cases move the horizon, growth, margins and discount rate in opposite directions. The cyclical case changes how margins and beta are set, and the multi-segment case changes how many DCFs are built.